A desktop technician at a city parks department reviews firewall logs after a pilot. The assistant was pointed at the city's own cloud account, yet the laptops still contact addresses run by Anthropic.

That is expected with Claude Desktop on third-party (3P), the mode that routes inference through a configured provider. For public sector and highly regulated environments using Google Cloud's Agent Platform or Amazon Bedrock, inference runs in the organization's cloud tenant. The deployment therefore operates inside whatever compliance boundary the provider and region give.

The desktop application itself also connects to Anthropic-operated hosts. Anthropic's "Turn off connections to Anthropic" guide lists each connection, what it carries, and how to turn it off. With all of them off, some connections can remain, for the standard installer's downloads, the Enterprise Admin Console, and optional features. Beyond that, the inference provider determines the deployment's compliance posture.